### Closing a support ticket about a Safety Case

*A customer who holds their own EFS bucket emailed us about a Safety Case. We can't respond to that case anyway, so I plan to link Anthropic's FAQ and close the ticket. OK?*

Keep the ticket open. You're right that a customer with their own bucket reviews their own Safety Cases and that your platform can't respond to them. Still, a platform offering Enterprise Frontier Safeguards (EFS) remains its customers' contact for Safety Cases, whoever holds the bucket.

The link wouldn't settle it either. The Enterprise Frontier Safeguards FAQ doesn't cover a company that gets EFS through a platform, which is exactly this customer's situation, so their question stays with you.